Can Claude be used for an application whose content is not in English, such as a recipe app with users in several countries? Claude works in many languages, and it performs strongly in them when measured against English. On Claude Platform this capability goes by the name multilingual support.